Expansion, Phase 2 of a Claude rollout, ends when three conditions hold. Every onboarded department has a maintained plugin (a package of skills and connectors) with a named owner. A workshop has been run in each department, and a majority of its attendees built or adopted a skill. Requests about connectors and governance are flowing through a defined process. The rollout then moves to Phase 3, Scale and Monitor.